# Decision guide: changing a Claude Managed Agents session after it has started

A session in Claude Managed Agents is a live instance of an agent. The right way to alter one depends on what needs to change.

**The agent needs a nudge but can keep working.** Send a `user.message` mid-run. The agent may pick it up at the next turn boundary.

**The agent is heading the wrong way.** Send `user.interrupt`, then a `user.message` with the new direction.

**New system-level guidance is needed.** Send `system.message`, which holds 1–1000 text items and appends to the session's system context. The agent's own `system` field stays fixed for the session. Model support is limited: according to the docs as recorded in the launch-your-agent repository's inventory, refreshed 2026-09-21, it worked on Claude Fable 5.1, Mythos 5.1, Fable 5, Mythos 5, Opus 5.5, Opus 5 and Opus 4.8, and other primary models reject it. While the session is waiting on `requires_action`, the event is accepted only when it trails a tool result in the same request.

**Tools or MCP servers must change.** Update the session's `agent.tools` or `agent.mcp_servers`, which covers permission policies and the web tools' domain lists too. No new agent version results, since the change is local to the session. It replaces the field in full, and the session has to be `idle`, so interrupt it first if it is running.

**The agent needs another file.** Add or remove `file` entries in `resources[]`, which is allowed on a running session.

**A different repository or a memory store is required.** Start a new session. `github_repository` and `memory_store` resources attach only at creation, though an attached repository's token can be rotated later.